A university research group on a Claude Team plan keeps its plugins in a private gitlab.com project. The group's owner tries to add it as an organization plugin marketplace and sees "No GitLab instance is configured for your organization yet."

She assumed that setup step was only for self-hosted servers. Claude requires a GitLab configuration for every GitLab host, gitlab.com included. She adds one in Organization settings > Git providers, then goes back and adds the marketplace.

A related message can appear afterward: "This URL isn't on a configured GitLab instance." It means she should compare hostnames. The hostname in the marketplace URL has to match a configured GitLab hostname exactly, so she checks the URL against the entry under Git providers and corrects whichever is wrong.